**When a host does not resolve in a Claude Code cloud session**

A host that fails to resolve in a cloud session may lie outside the allowed network domains. Claude Code 2.1.312 (October 27, 2026) began stating this as a possible cause, with the result that Claude names which host needs allowing. The wording presents it as a possibility and not a certainty. The explanation was added to the errors of the WebFetch tool.